**Key terms for offering ZDR to end customers on Amazon Bedrock**

**End customer.** A customer of your company, when your company builds on Claude. Only eligible business customers may be offered zero data retention on the models your terms cover, and having a user profile doesn't make an end customer eligible.

**Zero data retention (ZDR).** The retention treatment that eligible end customers' requests receive, while other end customers' requests stay on standard retention. On Amazon Bedrock it applies to an entire AWS account. It stops short of the user profiles: those records fall outside ZDR.

**User profile.** A record your company creates for an end customer. Creating one doesn't depend on the ZDR terms, so a company that hasn't accepted them can still build profiles.

**User profile ID.** The identifier that ties a request to an end customer's profile. Sending it needs no terms either. Once eligible traffic runs in the ZDR account on Amazon Bedrock, every request has the ID of its own end customer in the request body.

**Platform Zero Data Retention terms.** The terms an admin accepts in the Anthropic Verification Portal. They are needed to offer ZDR in promptable offerings, and they aren't a precondition for profile work.

**Confirmation.** The statement from your Anthropic account team that ZDR is on. You ask for it at the end of the Amazon Bedrock setup, after opting the account in and setting the retention mode. Two actions wait for it: shifting eligible end customers' traffic into the ZDR account, and telling those customers that ZDR applies.